**Nobody touched our marketplace's default setting, but `marketplace_updated` appeared in the feed. Is something off?**

Probably not, because that event has two triggers. On the Compliance API Activity Feed for Claude Enterprise, `marketplace_updated` is emitted when a plugin marketplace's default installation setting changes, and also when an administrator or owner starts a synchronization in claude.ai. A synchronization would explain what you saw.

Two other marketplace events exist. `marketplace_created` is emitted when the first upload creates the library marketplace. `marketplace_deleted` is emitted when a marketplace is deleted in claude.ai together with its plugins, and the plugins that go with it get no events of their own.